A bioinformatics researcher, Dr. Okafor, asks Claude to run a memory-hungry test over a large genome file in a Claude Code cloud session. The job dies partway through, although it finishes on her lab workstation.

The size of the machine is a likely cause. Cloud sessions in Anthropic-hosted environments run with these approximate resource ceilings:

* 4 vCPUs
* 16 GB of RAM
* 30 GB of disk

The figures are approximate and may change over time. The session's VM may stop tasks that need significantly more memory, such as large build jobs or memory-intensive tests. For work beyond these limits, she can run Claude Code on her own hardware through Remote Control, or use a self-hosted environment. Cloud sessions come with Pro, Max, Ultra, and Team plans and with Enterprise seats that include Claude Code.